Finding out how much of a project a move from `anthropic` Python SDK 0.x to 1.x will touch comes down to text search. Certain strings, such as `LegacyAPIResponse`, `max_tokens_to_sample` and `import httpx`, reliably flag code that the new major version may affect. Matches inside virtualenvs, `.git`, build output or vendored code are not wanted, so those places stay out of the search. For signals that are literal strings, the command to use is `rg -n -F` followed by the string.